# Review comments on a plan to replace axt-verify

A team proposes verifying its Access Transparency transparency log (beta) with a generic C2SP tlog-tiles client instead of `axt-verify`, Anthropic's open-source verifier. The plan reads:

> 1. Point the client at the log using our parent-organization key.
> 2. Compute proofs locally from hash tiles.
> 3. Pin today's published key fingerprints.
> 4. After a key rotation, drop the saved checkpoint and start over.

**Step 1: add a wrapper.** A generic client does not send what the Compliance API expects. Wrap it so that requests carry the `x-api-key` and `anthropic-version` headers. A parent-organization key also requires the `organization_id` parameter.

**Step 2: approved, with a condition.** Tiles are the log's primary interface, and the proof endpoints are merely a convenience. Confirm that the client supports ECDSA note keys. If it does, it can compute inclusion and consistency proofs itself.

**Step 3: plan for updates.** Anthropic publishes a planned rotation and its switch date with the key fingerprints at least 30 days in advance. A pinning verifier must have the new fingerprint and the switch date before that date arrives. If the design instead holds the verifier key set locally, it should fetch the set again whenever a signature shows a key hash it does not hold.

**Step 4: remove.** A checkpoint is a signed commitment to the log's whole history, and a saved one stays a valid starting point after rotation. The append-only proof from it does not depend on which key signed it. Verify one checkpoint signed by the new key, then verify a consistency proof from the saved checkpoint to that one. Together these two checks cover every earlier entry as well.